**Briefing for a code reviewer: event listeners in a Zoom Video SDK for Web application**

*What reference exists?* The partner-built Zoom plugin in Anthropic's knowledge-work-plugins GitHub repository contains an event-handling guide whose table covers 19 client events. They fall into ten categories, which are Session, Participant, Video, Audio, Share, Chat, Recording, Transcription, Device and Network.

*Which category is largest?* Audio, with four entries. `current-audio-change` signals a change in the local user's audio state. `host-ask-unmute-audio` signals that the host wants the user to unmute. `active-speaker` signals that the active speaker has changed, and `auto-play-audio-failed` signals that the browser blocked autoplay.

*Which names cover messages, recordings and captions?* Chat, Recording and Transcription have one table entry each. A received chat message fires `chat-on-message`, a change in recording state fires `recording-change`, and received transcription text fires `caption-message`.

*What should happen to listeners afterward?* A listener is a handler function registered for an event with `client.on()`. The guide says to remove listeners with `off()`, in the form `client.off('event-name', handlerFunction)`, in order to prevent memory leaks. Its `ZoomEventHandler` class records each handler in a `Map` so that all of them can be removed together:

```javascript
on(event, handler) {
  this.client.on(event, handler);
  this.handlers.set(event, handler);
}

destroy() {
  this.handlers.forEach((handler, event) => {
    this.client.off(event, handler);
  });
  this.handlers.clear();
}
```

A reviewer can check that the handlers registered with `on()` have a matching removal of this kind.